Seven skills divide up the work of building and running Agentforce agents in one Claude marketplace plugin. Architecture snapshots come from `agentforce-architecture-analyze`, Einstein Bot upgrades from `agentforce-bot-upgrade`, and single-session views from `agentforce-d360-analyze`. Building agents belongs to `agentforce-generate`, production analysis to `agentforce-observe`, persona design to `agentforce-persona-generate`, and test suites to `agentforce-test`. The plugin that bundles all seven is Agentforce ADLC.